One workspace owns each webhook endpoint in Claude Managed Agents, a beta feature on the Claude API and Claude Platform on AWS. That makes the workspace a choice to settle while you set up the endpoint that will receive event notifications. You make it with the workspace picker in the Claude Console, on the page named Webhooks, found at `platform.claude.com/settings/webhooks?workspace=default`.